A chief executive at a travel company hears her security team propose holding off on agents until they are completely safe. She asks when that will be, and where she can check what Anthropic itself has in place.

Anthropic Deputy CISO Jason Clinton ends "Zero risk isn't the job: a CISO's guide to agentic AI" with his answer: "Waiting for zero risk means waiting forever." The web is adversarial and the models are evolving fast, he writes, so the organizations that learn to size and accept this risk now are the ones that get the advantage. In his framing, a CISO's job is to make agentic risk legible and bounded so it can be deliberately accepted. The controls, attestations and white papers behind the guide are at trust.anthropic.com.